Error branches that work for a plain Claude API call can stay silent when an error arrives during streaming. An in-stream error, called an error event, has no failing status to match: the status is absent, or it is the 200 that the stream began with. Status-specific and code-specific classes are both passed over. What identifies the kind of failure is `error.type`, with values such as `overloaded_error`. In the latest Python SDK the check runs inside an `except anthropic.APIStatusError as e` branch:

```python
if e.type == "overloaded_error":
    print("\nOverloaded:", e.api_message)
else:
    raise
```